`thinking: {"type": "adaptive", "display": "summarized"}` is the Messages API setting that asks Claude Haiku 5.5 for a readable summary of its thinking, matching what Claude Haiku 4.5 returns.

```json
"thinking": { "type": "adaptive", "display": "summarized" }
```

Leaving out the `display` part changes the response: each thinking block from Claude Haiku 5.5 then has an empty `thinking` field and contains only a `signature`. Code that reads or shows thinking text needs the longer form of the setting.